Marketers who lack deep product expertise can still get help moving from ideas to action, making decisions faster, and speeding up or automating their workflows: that is the claim made on one plugin's page in the Claude marketplace. These benefits are the listing's own description of the plugin, which is called Adobe CX Enterprise Coworker.